**`~/.config/Claude-3p` when switching Claude Desktop packages on Linux**

`~/.config/Claude-3p` is the folder where each user's conversations and settings stay when you change packages for Claude Desktop on third-party (3P) on Linux. The standard package, which downloads its components from `downloads.claude.ai`, and the offline package, which has them built in, can each be installed over the other. The switch works in both directions.